**I have a pile of path-specific rules and nested CLAUDE.md files in a monorepo. Can Claude Code log which ones get picked up?**

Yes, with the `InstructionsLoaded` hook. Hooks are shell commands that Claude Code runs at fixed lifecycle events, and this one lets you record which `CLAUDE.md` and rules files are loaded, at what moment, and for what reason. It's useful for your situation: debugging path-specific rules and the lazy-loaded files in subdirectories. A subdirectory `CLAUDE.md` loads on demand rather than at launch and doesn't show under **Memory files** in `/context all`, so a log from the hook fills that gap.